**Q: First month on the Claude API and the bill surprised me. Where do I even start cutting costs?**

Three strategies are worth working through.

1. **Cache repeated context.** If requests share the same large content, such as a long document in `system`, turn on prompt caching with `cache_control={"type": "ephemeral"}` so later requests pay less for that portion.
2. **Match the model to the task.** `claude-opus-5-6` ($4.00 input / $20.00 output per 1M tokens) is the default for most tasks, `claude-sonnet-5-6` ($2.00/$10.00) suits high-volume production workloads, and `claude-haiku-5-5` ($0.10/$0.50) is only for simple, speed-critical tasks.
3. **Count tokens before sending.** In the Python SDK, `client.messages.count_tokens(...)` returns `input_tokens`, which you multiply by the model's per-token input price to estimate input cost in advance.